Switching Claude Desktop from the Latest release channel back to Stable, the default channel, does not replace the installed build right away. According to Anthropic's changelog entry of November 17, 2026, the app keeps its Latest build until a newer Stable release comes out. During that wait the user gets no Stable updates, including any security fixes.